**testdino-runs (TestDino plugin skill)**

`testdino-runs` is a skill in the TestDino plugin, which is published in the GitHub repository anthropics/claude-plugins-community. It is meant for work on automated test results held in TestDino: inspecting test runs, listing failed or flaky tests, debugging a failing testcase with historical context, and filtering runs. Its description names branch, commit, author, environment, browser, status and tags as things to filter by. TestDino's plugins connect Playwright, CI/CD and AI coding agents to test data through the TestDino MCP server.